**Q: We sync several plugins from one repository into our Claude organization, and one of them shipped a file it shouldn't have. How do I clear it from that plugin's old versions?**

Change any password or key in the file first. Since the plugin isn't the only one in its marketplace (the repository your Team or Enterprise organization syncs), replace it this way:

1. Remove its entry from `marketplace.json`, then sync the marketplace.
2. In **Organization settings**, check that it's gone from the **Inventory** tab or the **Plugins** page.
3. Add the fixed plugin back to `marketplace.json` and sync again.
4. Check its availability and any group settings.

If its folder is or was inside another plugin's folder, replace the outer plugin afterward too.